At a regional hospital group, a controller named Ingrid must bill marketing, facilities and HR separately for their use of Claude in Slack. All three departments share one #ask-claude channel, and she has been splitting the total into thirds.

Claude Tag shows spend in claude.ai by channel, so the fix is to make channels match departments. Ingrid should have the channels structured so that each maps to one team or department, and give those channels their own scopes. The per-channel breakdown at `claude.ai/admin-settings/usage/claude-tag` then reads as a per-team report, suited to showback (showing each team its cost) or chargeback (billing each team for it). Per-channel spend limits, set on the same page, act as team-level budgets. Usage covered by a promotional credit shows there as $0.00.